In "Building with the Claude 5.5 Family," an on-demand Anthropic webinar about Claude Opus 5.5 and Claude Sonnet 5.5, the Applied AI team shows how to build an eval suite, meaning a set of evaluations, from one's own tasks. The team demonstrates using that suite to choose the right model and to hill-climb on quality, that is, to improve results step by step. It also covers reusing the same suite as new Claude models ship.